**Worked example: a new machine that is still down at report time**

Suppose a recently installed machine stops, the technician uploads an unclear photograph, and the machine has not restarted when the morning report runs. The breakdown-to-next-report skill of the Claude for Manufacturing plugin, which chains `breakdown-diagnosis` into `daily-production-report`, has an instruction for each part of this case.

*The evidence.* With no history on the asset, Claude is told to turn to the manual and to sibling assets of the same model. If the close-out notes it reads are terse, it is to report honestly how much they cover and not read too much into a note that says only "fixed." For the photograph, it is to describe what can be seen and stop short of asserting a diagnosis.

*The duration.* The downtime record passed to the report has `duration_minutes` set to null. Zero is never used, because the log is sorted by minutes and a zero would rank this ongoing outage last. In the report, the record leads the exceptions, it is excluded from the minutes ranking, and the report says that it was excluded.

*The safety field.* The record must include `safety_flagged`. Were the value missing, it would be handled as unknown and not as false.

*The reply.* Because the downtime record is handed to another skill, Claude is told to save it and summarise it, never to paste it as raw YAML. Any memory block is written where the plant's memory lives, and the name on an approval is asked for, never taken from the account. These three rules come from `../../shared/replies.md`.